To spend fewer messages on clarification during a coding task in the Claude apps, describe your coding environment completely before the back-and-forth begins. Vague requests may need follow-up exchanges, and the number of messages available depends on your Claude plan. The recommended place for this full environment context is your initial message, so Claude has the background from the first turn and your message allocation is used efficiently.